Two valuable outcomes can come from a research crisis: the researcher may fix the problem while simultaneously upgrading the project, and may develop "reasoning-your-way-out skills", rated as the best growth opportunity. That is the case for calling adversity opportune. The case for calling it inevitable is that nearly every project hits an existential crisis or takes a sharp turn. Both claims belong to the Adversity Response Planning skill in Anthropic's Bio-Research plugin.